**We have a pile of contract documents and keep asking questions that span many of them. Does Anthropic's healthcare plugin do anything with contracts?**

It does. The `contracts` skill in the Claude for Healthcare plugin answers questions across a corpus of contract documents, meaning the whole collection rather than a single file, and it supplies verified citations with its answers. The plugin's README lists it for payers and providers, at `skills/contracts`. It arrives with the standard plugin install and loads only when relevant. As with every component of Claude for Healthcare, it is experimental, under active development, and provided as-is for evaluation against test or sandbox systems.